**Q: I assumed Harmonic in Claude only helps if I already know which company I want. I usually start with a description of the kind of startup I'm after. Am I out of luck?**

No, that assumption is mistaken. The Harmonic listing in the Claude marketplace says you can use natural language to find companies matching specific criteria, so you can begin from a description in ordinary words. Its tools include `search_companies_natural_language`, whose name matches that capability. There is also `typeahead_company_name`, a tool whose name points to company names. Harmonic works from proprietary data that the listing says covers millions of companies and the people behind them.